Queries at the end, meaning questions positioned after the documents they ask about, are a feature of well-structured long context prompts for current Claude models, including Claude 4.6 and later models and Claude Haiku 4.5. Long context here refers to large documents or data-rich inputs of 20k+ tokens. In tests, this placement can improve response quality by up to 30 percent. The gain applies especially to complex inputs made of multiple documents.